How long will a Claude model stay in service? A team running Claude Sonnet 5.6 or Claude Opus 5.6 has a commitment that retirement comes not sooner than December 21, 2027, and a team on an older model needs the same kind of information. Lifecycle status and retirement commitments for all Claude models are collected in one place in the Claude Platform docs, the Model deprecations page.